**Q: Polling vs. streaming for a Managed Agents session in Go**

*My plan is to call the event list endpoint on a timer to see what my Claude agent is up to. Is there a push-style option in the Anthropic Go SDK?*

There is. A Claude Managed Agents session can deliver its events over SSE (server-sent events), and the Go SDK (`github.com/anthropics/anthropic-sdk-go/v2`) exposes this under `client.Beta` as `StreamEvents`. Pass your context, the session's ID and an empty params struct, then defer the close straight away:

```go
stream := client.Beta.Sessions.Events.StreamEvents(ctx, session.ID, anthropic.BetaSessionEventStreamParams{})
defer stream.Close()
```

One limit matters when you switch over: the stream carries only events that occur after it opens. Open it before you send the user message that starts the work.